Keeping organizations from overspending by accident and sharing resources fairly among users are the aims behind the numbers that bound Claude API usage. Given those aims, each number marks the most an organization is allowed to use, with no guarantee that this amount is a minimum it will receive. This reading holds for both kinds of documented Claude API limits, the spend limits and the rate limits.